`ZOOM_ACCESS_TOKEN` and `ZOOM_REFRESH_TOKEN` appear under the heading "Runtime-only values" in the REST API environment variables reference of the Zoom plugin for Claude, which is kept at `partner-built/zoom-plugin` in Anthropic's knowledge-work-plugins repository. They are listed apart from the table of standard `.env` keys, which holds `ZOOM_CLIENT_ID`, `ZOOM_CLIENT_SECRET`, `ZOOM_ACCOUNT_ID`, `ZOOM_REDIRECT_URI` and `ZOOM_WEBHOOK_SECRET`.